While a playlist agent is pulling tracks for a party, the host types "no slow songs, please." The agent replies that a tool result contained text pretending to be from the user, and carries on with the ballads.

This comes from a safeguard. Claude Sonnet 5.5 is trained to resist indirect prompt injection, which means malicious instructions arriving through tool results or other content it reads during a task. Sometimes it mistakes a real user message for one. The trouble spots are a message placed inside a `tool_result` block, or one sent as a mid-conversation system message directly after a tool result. Claude Sonnet 5.5 may then ignore the message or ask the user to confirm it.

The host's words belong in a user turn, as a text block after the last `tool_result`.